Suppose a person in a Claude Console organization can use three workspaces, the parts of the organization where requests to Claude run. That person holds a role in each of the three, and these are workspace roles. Separately, they hold a single role for the organization itself, for instance developer or admin, which is their organization role.